**Checklist before adding memory stores to a self-hosted Managed Agents deployment**

Teams that run Claude Managed Agents sessions on self-hosted environments face platform limits on memory stores, the beta feature that lets an agent retain information across sessions. Work through these checks before building on it.

- [ ] **Is the platform one of the four that offer memory stores?** The Managed Agents API provides them in beta, for all models, on the Claude API, Amazon Bedrock, Claude Platform on AWS, and Claude Models on Google Cloud (Anthropic managed).
- [ ] **Is the platform Claude Platform on AWS?** A session on a self-hosted environment can't attach a memory store there.
- [ ] **Is it Claude Models on Google Cloud (Anthropic managed)?** Memory stores aren't supported for self-hosted environment sessions on that platform either.
- [ ] **Do any memory store calls send two beta headers?** On both of those platforms, and on the Claude API, pairing `managed-agents-2026-04-01` with `agent-memory-2026-07-22` produces a 400 error.
- [ ] **Is the zero data retention (ZDR) status understood?** Memory stores are not ZDR eligible. The one exception is self-hosted Managed Agents under Legacy ZDR, so self-hosting alone does not meet it.
- [ ] **Who deletes transcripts?** Sessions are stateful resources whose transcripts persist until you delete them.
- [ ] **Is the scope of the data handling status clear?** The ZDR status, with its Legacy ZDR exception, and the lack of HIPAA eligibility apply to `/v1/agents`, `/v1/sessions` and `/v1/environments`.

Platform support and retention eligibility are separate checks. The Legacy ZDR exception concerns data handling, while the limits on Claude Platform on AWS and on Google Cloud concern whether a self-hosted session can use a store at all.